**Registration questions for a Zoom event or a ticket type**

Registration questions in Zoom Events can be handled event-wide or for one ticket type. The event-wide set is at `/zoom_events/events/{eventId}/questions`, read by `getRegistrationQuestionsForEvent` (GET) and changed by `updateRegistrationQuestionsForEvent` (PUT). The set for a ticket type is at `/zoom_events/events/{eventId}/ticket_types/{ticketTypeId}/questions`, read by `getRegistrationQuestionsForTicketType` (GET) and changed by `updateRegistrationQuestionsForTicketType` (PUT). Anyone searching the Zoom plugin for Claude's Zoom Events API inventory will find even the event-wide pair under Ticket Types.